Raising the resolution of a finished video comes last in the workflow that the QuickDesign CLI skill teaches Claude. The segments are generated and concatenated first, and the upscale runs after that concat step, outside the main pipeline. For a request matching "Final video too low-res", the skill's decision tree points to Topaz video upscale, whose reference card is `models/topaz-video-upscale.md`.